**Decision Guide: Reading `purview_sensitivity_labels` in the Claude Compliance API**

The metadata that the Claude Compliance API returns for a chat file includes `purview_sensitivity_labels`, which reports the Microsoft Purview sensitivity labels that the file had when it was uploaded. The value is one of Found, NotApplicable, Unreadable, NotChecked or null. The questions below, taken in order, show what a given value allows a reader to conclude.

**Is the value null?** Then no answer is available. One cause is that Anthropic had not enabled the field for the organization when the file was uploaded. A project file always has null here. Null does not show that the file was unlabeled.

**Is the `type` one that the client does not recognize?** Treat it as an answer that is not known.

**Is the `type` equal to `found`, with an empty `labels`?** This is the only combination that means the file had no label.

**Is the rule meant to pick out labeled files?** Checking for `found` is not enough, because `found` alone does not mean that the file had a label. The rule must test the entries of `labels` and not only `type`. A rule that stopped at `type` would also match the files whose `labels` is empty.

**What can a reported label be used for?** The values come from unsigned text inside the file. They serve as a signal to alert on, and they are not proof of how the file is classified.